**Reporting absence in the alts-brief skill**

The alts-brief skill, part of Anthropic's Claude for Financial Advisors plugin, prepares a meeting brief on a client's alternative investments from platforms such as iCapital, Addepar and CAIS. Each pull of data from a platform is called a read. Several of the skill's instructions concern what Claude writes when a read supplies less than the brief needs.

The widest gap is a read that returns `NOTHING FOUND`. The skill treats that as an answer. Claude is told not to build the position table, and never to assemble an illustrative table in its place. The brief says "no alts positions found for [client] in [platform]" and names what the read searched, which lets the advisor distinguish a real absence from a bad search. Two explanations fit a zero result: the client may hold nothing, or the advisor may not be entitled to see that book. The skill tells Claude not to assert either one, and to suggest that the advisor confirm entitlements if positions were expected.

A narrower gap is a position without a name. iCapital, the skill notes, may identify a holding only by an internal product id, with no fund name, manager or strategy. Claude is not to infer any of these from the id, from a prior brief or from knowledge of the manager, since "a wrong fund name on a meeting document is worse than a missing one."

Flags, the items raised for the advisor's attention, follow the same logic. When one cannot be evaluated because its input is absent, such as the allocation target in the investment policy statement (IPS), the cash balance or an as-of date, Claude names the flag and says what is missing. A flag that vanishes silently reads as "nothing to worry about here" when the truth is "this couldn't be checked."